"Connection failed", shown for an MCP server in the "Connectors" menu of the Claude for Microsoft 365 add-in, tells the admin to check that the server meets the CORS requirements for connectors. An error after a member selects "Connect" calls for the same check. Wherever those requirements say `headers`, the names under the server's "Headers" setting in the Enterprise Admin Console apply. With OAuth sign-in, the authorization server must also meet the CORS requirements, and both servers must satisfy the OAuth sign-in requirements.